Two unauthenticated requests, both sent from outside your own network, show whether Anthropic can retrieve the public keys of your Idira Secure Workload Access (SWA) trust domain when federating to the Claude API. The second one goes to `jwks_uri`, where `keys` must not be empty. You learn that address from the first one, whose response also has an `issuer` value that has to match your issuer URL exactly. The first request targets the trust domain's `oidc_discovery_url`, which returns its OpenID Connect discovery document.